A technical writer is tidying a Claude for Legal skill in which a required check has one exception. The current heading leads with the exception and mentions the check in parentheses, and he wonders whether the order matters. According to the contributing guide in anthropics/claude-for-legal, it does. A gate header, the heading that introduces a check the skill must apply, should be written so that the gate is default-on. When an exemption exists, the heading is phrased as the gate and the exemption is narrowed in a sub-bullet, "not the other way around." The guide's reasoning concerns later changes: "A load-bearing parenthetical is a bug waiting to be reintroduced by the next edit." He rewrites the heading so that it states the gate itself, then moves the exception into a narrowly worded sub-bullet beneath it.